ADEA disparate treatment has a four-element baseline in the element templates of the claim-chart skill, found in Anthropic's claude-for-legal repository, which cites *Gross v. FBL Fin. Servs., Inc.*, 557 U.S. 167 (2009). The plaintiff is 40 or older, was qualified for the position, and suffered an adverse employment action. The fourth element is but-for causation: age was the but-for cause of the adverse action, not merely a motivating factor. The governing statute or the jurisdiction's pattern instruction controls over the template.